**Making isolation the default for an environment**

Suppose you start Claude Desktop Code tab sessions from the same saved environment and want them to default to an isolated copy of the Git repository, a Git worktree, instead of the project folder. For saved local environments and saved SSH environments, that preference can be stored on the environment. Create the environment, or edit an existing one, and set **Worktree** there to make it that environment's default.